An analyst at an engineering consultancy is designing a database table to track the pages and documents that staff create with Claude, and he needs to know which columns to plan. The List Code Artifacts endpoint of Anthropic's Compliance API (`GET /v1/compliance/apps/code/artifacts`) supplies the records. Each Artifact object in the response's `data` array has ten fields:

- `id`, `artifact_type` and `name` say which Artifact it is, its kind and its current title.
- `organization_uuid`, `owner_user_id` and `user` say where it belongs and who owns it.
- `read_mode` says who can view it: `owner`, `users`, `org` or `public`.
- `published_version_id`, `versions` and `updated_at` cover versions and timing.

His schema must allow null in `name`, `owner_user_id`, `published_version_id`, `updated_at` and `user`. The `versions` array is empty for a Claude Doc or a Claude Sheet.